**What does one round of eval hill-climbing look like?**

*New to this. I get the idea of "improve my Claude app against an eval", but what happens in each iteration, and does it go on forever?*

The approach is written down in a short paragraph that you approve beforehand. In one example approach for `/claude-api hillclimb`, each round goes like this:

1. A fresh analyzer reads the train traces, meaning the full transcripts of the cases in the train split, and proposes one change.
2. That change is applied.
3. The full eval set is rerun.
4. A status table is posted.

The example also caps the run at 8 rounds max. That number is illustrative: how many rounds to run and when to stop are your decisions.